**Q: How long does the setup interview for the Commercial Counsel plugin take, and should I prepare anything?**

Plan on about ten minutes. The setup step for the Commercial Counsel plugin in Anthropic's claude-for-legal repository is the cold-start interview, a conversational first run started with this command:

```
/commercial-legal:cold-start-interview
```

Have 5-10 recent signed agreements ready to share. The plugin's README says more is better and that 20 gives a clearer pattern. It asks for signed agreements so it can see how your team's positions show up in real deals, alongside its questions about your playbook positions and escalation rules.